**Blocking file reads for a whole team in Claude Code**

When every contributor to a repository should have Claude Code blocked from opening certain files, the `Read` deny rules belong in a committed settings file. A copy at the repository root serves sessions started at the root. It is not passed down to a session started in a subdirectory such as `packages/api/`, since parent directories' project settings are not inherited, so each package needs its own copy in that case. The file to commit is `.claude/settings.json`.